**The laptop icon in a Claude Code project thread**

The laptop icon in a thread's header shows whether your computer is connected while a Claude Code project thread runs on it through Remote Control. Click the icon to see which folder the thread is using or to turn the connection off. The thread depends on that machine: it pauses while the computer is asleep, and it stops if the Claude desktop app or `claude remote-control` quits. Projects are in public beta.